# Commit history: cleaning up a help-desk agent on Claude Opus 5

These commit messages from an example project record four changes to an agent on the Claude API, each with the Anthropic measurement behind it.

**1. Drop effort-inflating lines from the system prompt**

Removes "verify twice" and "be maximally thorough", both left from Claude Opus 4.8. On Anthropic's 44 support tickets, deleting the first lowered Claude Opus 5's cost per ticket by a third, and deleting the second saved nearly as much. Overall, prompts written for Claude Opus 4.8 cost 36% more per ticket on Claude Opus 5 with the same accuracy, and auditing them took 14% off Claude Opus 5's cost (roughly 3.43 down to 2.93 US cents).

**2. Remove the retired thinking setting, contradictory rules, and hand-rolled scratchpad**

This commit targets correctness. On Claude Opus 5, taking out each of these three patterns brought back 7 to 11 points of accuracy.

**3. Stop pasting CSV exports into the prompt**

Aggregate questions, such as totals and counts, now go through a file uploaded with the Files API and the `code_execution_20260120` tool. Anthropic asked Claude Sonnet 5 and Claude Opus 5 a set of 25 such questions over a CSV of 1,862 rows. With the data in context, the job could not finish at the default thinking setting. With thinking off, output capped at 4,000 tokens, and no prompt caching, Claude Sonnet 5 got 26.7% right on average in context.

**4. Note the limit on animated GIF attachments**

The Claude API uses only the first frame of an animated GIF sent as an image, so later frames of a customer's recording go unused. A PNG of that first frame counted as the same number of input tokens in Anthropic's cache duration measurement.